**Three pages for the teacher, two for each worksheet**

Three pages is the upper limit for the teacher's differentiation plan, and two pages is the upper limit for any single student worksheet. Both maximums apply when an existing social studies lesson is adapted into below, at and above proficiency-level versions. They appear in `references/social_studies.md`, as part of the mapping for `differentiation.json`. That file belongs to the `k12-lesson-differentiation` skill in the anthropics/k12-teacher-skills GitHub repository.